Tomasz, a magazine editor, asks Claude in the editorial Slack channel to compare documents from his own drive. For routine schedules he is happy to have the answer appear right away. For one rough draft, he would like to read the reply before his colleagues do.

Claude Tag (beta), Anthropic's product for adding Claude to a Slack channel, leaves this choice to the person whose personal connectors are used, meaning the tools connected to their own Claude account. In review mode, Tomasz sees each response before it posts to the channel. In auto mode, the response posts automatically unless Claude determines there is sensitive content that needs his review. He can use auto mode for the schedules and switch to review mode for the draft. Anthropic described both modes on September 24, 2026, and said Enterprise admins will be able to require review for everyone.